**The earlier Opus, Sonnet, and Haiku group**

Claude Opus 4.8, Claude Sonnet 5, Claude Haiku 4.5, and the Claude Opus, Sonnet, and Haiku models before them form one group for thinking block compatibility. Every Claude model can read the blocks that this group writes. As destinations, the group's models are limited: they read blocks only from each other. Blocks from Claude Opus 5 or Claude Sonnet 5.5, for example, are dropped on a request to Claude Opus 4.8.